Recording order in a measured latency search, which compares many latency changes to a Claude API workload on an eval, follows two requirements. The decision rules and the plan are entered in the report file before the first comparison. After that, the results of each stage are written down before anyone reads the results of the following stage. The purpose is that no rule gets chosen after its result has been seen.